Mei's agenda app for Zoom meetings connects to the other participants' copies, but she is unsure how to package her state object for sending and how a receiving copy should tell one kind of message from another.

In the SDK message passing examples of the Zoom plugin for Claude, part of Anthropic's knowledge-work-plugins repository, a message travels as a JSON string in the `payload` field of `zoomSdk.postMessage()`. The object inside has a `type` label. Receivers listen for `onMessage`, parse `event.payload`, and check `type` before applying anything:

```javascript
async function broadcastState(state) {
  await zoomSdk.postMessage({
    payload: JSON.stringify({ type: 'state-sync', data: state })
  });
}

zoomSdk.addEventListener('onMessage', (event) => {
  const message = JSON.parse(event.payload);
  if (message.type === 'state-sync') {
    applyState(message.data);
  }
});
```

Only messages labelled `state-sync` reach `applyState`. In this pattern all participants first call `await zoomSdk.connect()`.